The "Following Up After Silence" template of the `/draft-response` skill, in Anthropic's customer-support plugin, is a short check-in for a customer who has not replied. It reminds the customer what was sent and on what date, saying the sender wanted to make sure it "didn't get lost in the shuffle." A brief restatement of what is needed or offered comes next, and the message ends by inviting the customer to name a better time if now isn't good.